`OpenGLVideoRenderer` is the example OpenGL renderer in the Linux Video SDK guide of the Zoom plugin, a partner-built Claude plugin in Anthropic's knowledge-work-plugins repository. It implements `IZoomVideoSDKRawDataPipeDelegate`. When `onRawDataFrameReceived` delivers a YUV420 frame, it uploads the Y (luminance), U and V (chrominance) planes as three separate `GL_LUMINANCE` textures with `glTexImage2D`, and a shader converts YUV to RGB on the GPU.

```cpp
glBindTexture(GL_TEXTURE_2D, yTexture_);
glTexImage2D(GL_TEXTURE_2D, 0, GL_LUMINANCE, 
            width, height, 0, GL_LUMINANCE, GL_UNSIGNED_BYTE, 
            data->GetYBuffer());

glBindTexture(GL_TEXTURE_2D, uTexture_);
glTexImage2D(GL_TEXTURE_2D, 0, GL_LUMINANCE, 
            width/2, height/2, 0, GL_LUMINANCE, GL_UNSIGNED_BYTE, 
            data->GetUBuffer());

glBindTexture(GL_TEXTURE_2D, vTexture_);
glTexImage2D(GL_TEXTURE_2D, 0, GL_LUMINANCE, 
            width/2, height/2, 0, GL_LUMINANCE, GL_UNSIGNED_BYTE, 
            data->GetVBuffer());

RenderWithYUVShader();
```